A backend developer at a small software shop spends most of her afternoon watching a coding agent work. She approves one step, waits, checks the result and approves the next, and she wonders whether the people who build the tool use it in a different way.

Anthropic's Code with Claude site lists a session on that question. The listing describes it as a walkthrough of the workflows that Claude Code engineers use to get the most out of the agent, and it opens with the pitch "Stop babysitting your AI and start orchestrating it." The contrast in that line, between babysitting and orchestrating, matches her complaint, and the workflows on offer are the engineers' own. The session page is at https://claude.com/code-with-claude/session/sf-rearchitecting-your-workflows-with-claude-code.